Sessions that go through Claude Code's self-hosted Agent Proxy may call hosts running in the same Kubernetes cluster. Each such host needs its own rule in the proxy's NetworkPolicy: an `egress` item that names the host's pods and port. Some network plugins match cluster IPs, and with those you also allow the cluster IP of each host and of DNS. A different edit applies to clusters where no monitoring or load balancer reads the health port `8081`. There, remove the whole `ingress` item for that port, together with its `ports` field.